`anthropic_access` is the activity that Claude Platform's Access Transparency feature writes to an organization's Compliance API Activity Feed. With Access Transparency enabled, one such activity is written for each human view of the organization's retained covered content by an Anthropic employee. Covered content means in-scope prompts and responses sent through the Claude Messages API or Claude Code sessions. Anthropic's internal tooling that can reach this content is instrumented to emit an event on every view.